**Timeline: KPMG's AI Work, as Described by Todd Lohr**

Todd Lohr, KPMG US Vice Chair and Head of Client Technology & Innovation, traced his firm's path with AI in an interview that Anthropic published on November 23, 2026. Relative dates below count from that interview.

**Ten years earlier.** Lohr said KPMG focused on predictive analytics, machine learning, and very bespoke applications of large language models (LLMs) for clients.

**The previous three years.** He characterized this period as one of bringing general intelligence to clients and to KPMG's workforce.

**Already under way in November 2026.** Tax and private equity were the two areas where, by Lohr's account, KPMG had started using Claude to create AI-native ways of working.

**November 23, 2026.** Anthropic's Enterprise Frontier Safeguards (EFS) was in public beta on this date. Anthropic states that EFS offers state-of-the-art detection of sophisticated misuse and remains compatible with zero data retention, or ZDR. Under ZDR, enterprises' data is retained neither by Anthropic nor by any cloud providers. Lohr said data retention was what stood out when KPMG had its early look at EFS, because the firm is the trustee of its clients' data in some of the most sensitive, regulated environments.

**The next several months (a prediction).** Lohr expected an "acceleration effect." In his words, "As AI enables organizations to identify vulnerabilities and risks faster, AI will also become increasingly important to responding at that same speed." This entry records his forecast, not an outcome.